`ANTHROPIC_BEDROCK_BASE_URL`, `ANTHROPIC_VERTEX_BASE_URL`, `ANTHROPIC_FOUNDRY_BASE_URL` and `ANTHROPIC_AWS_BASE_URL` are provider-specific base URLs that point Claude Code at an LLM gateway. Each is set together with the variables for its provider. They apply when the gateway fronts Amazon Bedrock, Google Cloud's Agent Platform, Microsoft Foundry, or the Claude Platform on AWS. With Amazon Bedrock and Google Cloud's Agent Platform, Claude Code also switches to the provider's native request format.